**Tidying up: may I hoist mid-chat system messages to the top, or should they stay put?**

*My linter flags any `role: "system"` message inside `messages` as a risk to thinking blocks. It also flags turn-scoped messages that have been cleared.*

Their presence is not the risk. The Claude API's preserved-thinking prefix check verifies that the conversation ahead of a replayed thinking block is unchanged. A mid-conversation `role: "system"` message, or a turn-scoped message that has been cleared, keeps thinking valid under two conditions: it is left where it was in the history, and it is replayed verbatim on later requests. Hoisting one to the top gives up the first condition, so leave them in place. Have the linter flag code that moves, rewords or deletes such messages.